Near the top of a Ruby script for a choir's sheet-music library, Claude is asked to categorize new arrivals. The tracing setup was pasted in later, at the bottom of the file, and the librarian's nephew who maintains the script wants that first request traced too.

Order matters for OpenTelemetry tracing with the Anthropic Ruby SDK. The tracer provider is registered through an `OpenTelemetry::SDK.configure` block, and that registration must happen before the first SDK call that should be traced. He moves the block above the Claude API calls:

```ruby
require "anthropic"
require "opentelemetry/sdk"

OpenTelemetry::SDK.configure do |config|
  config.add_span_processor(
    OpenTelemetry::SDK::Trace::Export::SimpleSpanProcessor.new(
      OpenTelemetry::SDK::Trace::Export::ConsoleSpanExporter.new
    )
  )
end

client = Anthropic::Client.new
```

This particular configuration prints each span, meaning each recorded operation, to the console. The categorizing request goes after these lines.